Seeing a rate limit group listed for a Claude workspace doesn't mean that every limiter in it was overridden. A workspace may set its own `requests_per_minute` and `input_tokens_per_minute` for a model group and store nothing for `output_tokens_per_minute`, in which case the organization's output token value applies. The Rate Limits API expresses that by omission: in the default response of `/v1/organizations/workspaces/{workspace_id}/rate_limits`, a limiter with no workspace override is simply absent from the group's `limits[]`.